An inventory assistant for a bike shop turns on several experimental Claude features at once, and one of them is breaking the call. Alisha Wilson has been removing them one at a time and resending to find the culprit.

Reading the response is quicker. When the `anthropic-beta` header, which lists beta feature names separated by commas, contains an invalid name, the Claude API returns a `400` error whose message quotes the offending value in backticks. For a value of `invalid-beta-name`, the message reads:

```text
Unexpected value(s) `invalid-beta-name` for the `anthropic-beta` header. Please consult our documentation at platform.claude.com/docs or try again without the header.
```

Alisha should log the `message` field of the response's `error` object. The quoted value tells her which entry to compare with the feature's documented name, and the closing words offer a fallback: retry with the header removed.